A developer at a ski-resort booking company has connected an Amazon S3 bucket and the company's own encryption key to a Claude Platform workspace, and she is drafting an email asking Anthropic for a list of everyone who has touched them. Her own logs already answer that question. With Enterprise Frontier Safeguards (EFS), which is in beta, an organization checks who reaches its S3 bucket and its customer-managed key by reading logs that it controls. For the bucket, she opens **Event history** in AWS CloudTrail in `us-east-2` and reads the `AssumeRole` calls into the IAM roles that her setup created. For the key, she reads the key's audit log once the key has taken effect. The email becomes necessary if she finds a caller other than the expected ones, which she should report to her Anthropic account team.